**Which headers does the list-models call take? Version? Workspace?**

Both. The Claude API's List Models endpoint, `GET /v1/models`, accepts two optional headers, each holding a string: `anthropic-version` and `anthropic-workspace-id`. Neither is marked as required, so you include each one when you need it. A typical request sends `anthropic-version` together with the API key in the `Authorization` header, and `anthropic-workspace-id` can be added as one more header line:

```bash
curl https://api.anthropic.com/v1/models \
    -H 'anthropic-version: 2026-10-21' \
    -H "anthropic-workspace-id: $WORKSPACE_ID" \
    -H "Authorization: Bearer $ANTHROPIC_API_KEY"
```

Here `$WORKSPACE_ID` is a shell variable that you set yourself.